**Q: What should a bash script do when a setting is missing from `.claude/plugin-name.local.md`?**

A: Two patterns appear in the parsing reference of the plugin-settings skill, part of the plugin-dev toolkit for Claude Code. `$FRONTMATTER` is the YAML between the file's `---` markers. A field with a default falls back to that default when the extracted value is empty:

```bash
VALUE=$(echo "$FRONTMATTER" | grep '^field:' | sed 's/field: *//' | sed 's/^"\(.*\)"$/\1/')
if [[ -z "$VALUE" ]]; then
  VALUE="default_value"
fi
```

An optional field is used only when its value is non-empty and is not the text `null`:

```bash
OPTIONAL=$(echo "$FRONTMATTER" | grep '^optional_field:' | sed 's/optional_field: *//' | sed 's/^"\(.*\)"$/\1/')
if [[ -n "$OPTIONAL" ]] && [[ "$OPTIONAL" != "null" ]]; then
  echo "Optional field: $OPTIONAL"
fi
```